A colorblind reader may not be able to tell two chart series apart if hue is their only difference. Pattern fills, direct labels, or varied line styles such as solid, dashed and dotted give that reader another way to separate them. Adding one of these cues, and never depending on color alone, is the rule set for Claude by the data-visualization skill of the Data Analyst plugin in Anthropic's knowledge-work-plugins repository.